"Multiple Configuration Questions", Pattern 2 in the interactive-commands reference of the plugin-dev plugin's command-development skill, has a Claude Code slash command ask several questions in a single AskUserQuestion call and then process all the answers together into a cohesive configuration. Its example covers language, test framework, CI/CD platform and features. The last of the four is multi-select and shares the call with three single-select questions:

```markdown
**Question 4:**
- question: "Which features do you need?"
- header: "Features"
- multiSelect: true
- options: Linting, Type checking, Code coverage, Security scanning
```